**Q: Our release pipeline produces some extra details we'd like to attach when we publish our server to the MCP Registry. Will the registry keep fields of our own, and how much can we send?**

It will, provided you put them in the right place. Custom metadata under this key is preserved when publishing to the MCP Registry:

```
_meta.io.modelcontextprotocol.registry/publisher-provided
```

It lets publishers include metadata specific to their publishing process, which fits your pipeline details. Watch the size: the limit is 4KB, meaning 4096 bytes of JSON. Publishing fails if the limit is exceeded, so have your pipeline keep the custom metadata within it. The MCP Registry is in preview, and breaking changes or data resets may occur before general availability.